**The `url` image source**

The `url` source type lets a Messages API request refer to an image by its address. The `image` block's `source` has a `type` of `url` and a `url` field with the address. It goes in the `user` message's `content` array, and a `text` block with the question can follow it. This Python SDK call sends one to Claude Opus 5.6:

```python
import anthropic

message = anthropic.Anthropic().messages.create(
    model="claude-opus-5-6",
    max_tokens=1024,
    messages=[
        {
            "role": "user",
            "content": [
                {
                    "type": "image",
                    "source": {
                        "type": "url",
                        "url": "https://platform.claude.com/docs/images/vision-example.jpg",
                    },
                },
                {"type": "text", "text": "What is in the above image?"},
            ],
        }
    ],
)
```